Claude Sonnet generates the real-time interactive learning visualizations in Solvely, the AI learning platform from Solvely.ai. Students can manipulate the variables in a visualization; the example in Anthropic's case study is shifting supply-demand curves by changing input values. The case study describes the result as a more effective learning experience than a static textbook.